A food bank's volunteer developer worries that one busy morning of rate limiting will switch off the recurring donation summary for good. She plans a script that checks the schedule and switches it back on.

On Claude Managed Agents, the recurring job is a scheduled deployment, and rate limits do not switch it off. Recoverable failures, rate limits included, never auto-pause a deployment. An automatic pause happens only when a scheduled run fails with a non-recoverable error: an archived subagent, or an archived or missing environment.

The webhook `deployment.paused` is the signal to watch. It fires for those automatic pauses and also for pauses made by request, so receiving it does not prove a failure. Rather than unpausing blindly, the handler fetches the deployment and alerts someone if the pause was unplanned. That person checks the subagents and the environment; `deployment.unpaused` later confirms that the schedule resumes.